Bench researchers, computational scientists and clinical scientists who work in the life sciences have a Claude Academy course aimed at them specifically. Having used AI before is not a prerequisite, which makes it suitable for complete newcomers. The course these practicing life scientists should look for is the beta program AI Fluency for Scientists.